The step **List the CAs in use** has the engineer print a certificate authority (CA) fingerprint for each install of a Claude Enterprise MCP tunnel under check. Stopped installs count, and so do installs that share a cluster or host. On Helm, the engineer uses each install's own name and cluster context. On Docker Compose, the engineer uses each install's own deployment directory.